**Worked example: one customer, from API key to a second organization**

A summarization app has been calling the Claude API with a key supplied by its customer, Northwind. The developer moves Northwind to Linked billing, part of Claude Platform OAuth (beta), where the customer's linked Claude organization pays.

*The switch.* She links Northwind to the user profile that represents it in her organization and stores the `connection_id`. Her back end now bills Northwind's requests as her operator service account, setting `bill_to: "user_profile"` in `billing_policy`. She deletes the stored key and tells Northwind that it is gone.

*What the Console shows.* On her User profiles page, Northwind's **Requests** count grows. **Your spend** gains nothing from these requests, since Northwind pays for them.

*What runs under her organization.* The traffic now counts against her rate limits and follows her data terms. Customer-side zero data retention, a business associate agreement (BAA), customer-managed encryption keys (CMEK), or an IP allowlist would not apply to it.

*What she pays for.* Her nightly job for Northwind uses Message Batches, which can't bill a customer, so that cost becomes hers. Claude Managed Agents and billable code execution work the same way. Had Anthropic limited her organization to billing customers, none of the three would be available to her.

*Checking the link.* She checks link status each time Northwind starts a task that bills it. Checking on a refused request or on a schedule are the other options, and checking more often trades extra requests for earlier detection.

*A later move.* Northwind eventually relinks through another of its Claude organizations. The spend cap that its first organization had for her app does not follow it there.